Whenever a show's Slack channel is absent from its data, a podcast network's admin tool prints "Claude settings: unknown". Producers want a real answer for those channels.

The data comes from the Claude Tag API, which is in beta and limited to Claude Enterprise organizations. Its channel lists hold only channels that are set up. Any other channel stores no settings of its own, so it follows its workspace, and the workspace's values are the answer to display.

The tool already calls List Slack Workspaces. With `include_inherited` set to `true`, each workspace comes back with its inherited values, and the developer shows those for an unlisted channel, labeled "follows workspace". If the organization connected a Slack Enterprise Grid, the tool should also list the channels stored under the Grid's ID before it treats a channel as not set up.